Automation can strip the admin role from people in a Claude Console organization, or remove them entirely. The condition is a credential able to manage admins through the Admin API, such as an admin's access token from `ant` CLI sign-in or an API key under the exception for API keys. How the automation handles admins deserves review whenever it holds one. The case to watch is a member-sync script, which copies members and their roles from another system like an HR system or identity provider.